# Questions and answers on failed Managed Agents deployment runs

These answers concern `GET /v1/deployment_runs`, the Claude API's beta endpoint for listing the runs of Managed Agents deployments. A failed run carries an `error` object with a `type` and a `message`.

**Which headers does the endpoint accept?**
It accepts `anthropic-version`, `anthropic-beta` and `anthropic-workspace-id`, each of them optional. A typical call for failures looks like this:

```bash
curl "https://api.anthropic.com/v1/deployment_runs?has_error=true" \
    -H 'anthropic-version: 2026-10-21' \
    -H 'anthropic-beta: managed-agents-2026-04-01' \
    -H "Authorization: Bearer $ANTHROPIC_API_KEY"
```

**How do I tell what no longer exists?**
Four types name the kind directly: `environment_not_found_error` for the deployment's environment, `vault_not_found_error` for a referenced vault, `file_not_found_error` for a referenced file resource, and `skill_not_found_error` for a skill referenced by the deployment's agent. A fifth type, `session_resource_not_found_error`, appears when a referenced resource is gone and its kind was not reported.

**Why would a run in a self-hosted environment fail over resources?**
When a deployment configures resources and its self-hosted environment cannot mount them, the run records `self_hosted_resources_unsupported_error`.

**Can network rules stop a run?**
They can. If the environment's network policy blocks the host of an MCP server that the deployment's agent uses, the run fails with `mcp_egress_blocked_error`.

**What if the error type says little, or my client has never seen it?**
The type `unknown_error` is the fallback for a run that failed from an unknown or unexpected cause. For a new type that your client doesn't recognize, matching on the `message` field by itself is an option.